A user who approves an app's request in Sign in with Claude (beta) hasn't allowed the app to charge them or to use Claude on their behalf. The approval lets the app receive identity details in a signed ID token. A developer whose goal is for customers to cover the cost of the Claude usage in a product needs a different feature, called Linked billing.